**Claude for Outlook picked up my email style, and I'd like it to forget. Will that also throw out my chats and the things it remembers about me?**

No, those stay. Go to the add-in's settings and, under "Writing style", select "Delete what Claude has learned about my writing". On that device, it deletes your writing style guide, scratchpad, saved edits to drafts, and draft preferences from `claude-mail-style`, the browser store that holds them. It also empties the Writing style field, including any text you typed there yourself.

Memory notes and saved conversations are not deleted. Saved conversations can still hold scratchpad text and proposed writing style changes from earlier messages. The option also cannot delete anything that was already sent to the model endpoint.